**I'm the admin. One user's sandbox notice in Claude Desktop gives a reason at the end, another user's doesn't. What do I do for each?**

The **Claude Code notice** appears in local Code sessions on macOS or Linux, in Claude Desktop 18.19841.1 and later, when the sandbox is on but doesn't start. Its ending decides your next step.

If it finishes with `Cause:`, fix the stated cause on that device. When Linux packages are missing, prepare the machine in order: install `bubblewrap` first, confirm that it starts for the users who run sessions, and add `socat` only if every check passes.

If there is no `Cause:`, ask the user to open a new session. Should the notice return, have them send you the error from the failed command shown above it.